**Lab: assemble a Python script that authenticates to Claude through Okta**

*Goal:* call the Claude API using Workload Identity Federation (WIF), where an Okta JWT is exchanged for an Anthropic access token. You supply `build_signed_client_assertion()`, which returns an RFC 7523 JWT signed with your Okta app's private key.

**Part 1: the provider.** Post four form fields to the issuer's `/v1/token` path.

```python
import os
import httpx2
import anthropic
from anthropic import WorkloadIdentityCredentials


def fetch_okta_token() -> str:
    response = httpx2.post(
        f"{os.environ['OKTA_ISSUER']}/v1/token",
        data={
            "grant_type": "client_credentials",
            "scope": "anthropic.access",
            "client_assertion_type": "urn:ietf:params:oauth:client-assertion-type:jwt-bearer",
            "client_assertion": build_signed_client_assertion(),
        },
    )
    response.raise_for_status()
    return response.json()["access_token"]
```

The scope `anthropic.access` is an example, so use one granted on your authorization server. The returned string is Okta's JWT, the identity token. The Anthropic access token is a separate credential obtained in exchange for it.

**Part 2: the client and a request.**

```python
client = anthropic.Anthropic(
    credentials=WorkloadIdentityCredentials(
        identity_token_provider=fetch_okta_token,
        federation_rule_id=os.environ["ANTHROPIC_FEDERATION_RULE_ID"],
        organization_id=os.environ["ANTHROPIC_ORGANIZATION_ID"],
        service_account_id=os.environ["ANTHROPIC_SERVICE_ACCOUNT_ID"],
        workspace_id=os.environ.get("ANTHROPIC_WORKSPACE_ID"),
    ),
)

message = client.messages.create(
    model="claude-opus-5-6",
    max_tokens=1024,
    messages=[{"role": "user", "content": "Hello, Claude"}],
)
print(next(block.text for block in message.content if block.type == "text"))
```

**Check your understanding.**

1. Which variable forms the base of the Okta URL? `OKTA_ISSUER`.
2. Which variable is read with `os.environ.get`? Only `ANTHROPIC_WORKSPACE_ID`. The rule, organization and service account IDs use bracket lookup.
3. Is the provider called or passed? It is passed as `fetch_okta_token`, without parentheses.
4. What federation detail appears in `client.messages.create`? None, because the credentials are set on the client.